**Q: Where does the S&P Global tear-sheet skill save its calculated metrics, and in what format?**

They go to `/tmp/tear-sheet/calculations.csv`, a CSV file with the columns `metric,value,formula,components`. The tear-sheet skill, from the S&P Global plugin in anthropics/financial-services, has Claude write this file in Step 3b, the pass that computes derived metrics such as margins, growth rates and net debt. Each row records the result together with the formula and the input numbers. The skill's example rows are:

```
metric,value,formula,components
gross_margin_fy2024,72.4%,gross_profit/revenue,"9524/13159"
revenue_growth_fy2024,12.3%,(current-prior)/prior,"13159/11716"
net_debt_fy2024,2150,total_debt-cash,"4200-2050"
```